**I read the 30-day sandbox limit in Claude Managed Agents as "30 days since last use." We run jobs in the session daily, so we're safe?**

No, that reading is wrong. In Claude Managed Agents (beta), the 30 days count from the moment the sandbox is created, and activity does not extend the window. A session used every day reaches the limit on the same date as one left untouched.

Once the window closes, the sandbox state, including files and installed tools, is unrecoverable. You can still resume the session with a `user.message`, and its conversation history remains until you delete the session, but the agent works from a fresh sandbox.

Because your daily jobs depend on sandbox contents, have the agent write the important artifacts to outputs before the 30 days end.